**Q: Since the Quality Register in Claude for Manufacturing knows which defects were a supplier's fault, I figured that's where I'd go for the supplier picture. Right place?**

Not for that. The Quality Register, the plugin's dashboard of NCRs (nonconformance write-ups), shows supplier-caused only as a flag. The supplier signal stays on its own Supply Chain page, as `command-center.md` lays out, so that is the page to look at for suppliers.

The other flag in that part of the register concerns repeats. When an NCR is a recurrence and its previous fix did not hold, Claude for Manufacturing flags that on the NCR's row. Both kinds of flag come after the open items table and before the closed items in the page order.